# A developer can still reach the production server

Fatima, an infrastructure lead, limited Claude to her team's development machines. She is then surprised to see a developer open a terminal on the same laptop and log in to a production server over SSH.

Nothing is misconfigured. The setting she used, `sshHostAllowlist`, belongs to SSH remote sessions in Claude Desktop on third-party (3P), version 1.40609.0 or later, in which the Claude Code engine runs on a host reached over SSH. The allowlist limits which hosts Claude Desktop connects to. It doesn't limit what the device can reach over SSH from a terminal.

Fatima keeps the allowlist so that Claude Desktop starts sessions only on trusted development hosts. To stop laptops from reaching production over SSH, she uses network controls, which are also the tool to use wherever a hard boundary is needed.